**Getting a list of running sessions without copying it off the screen**

Every afternoon Priya, a backend developer, looks at her terminal and retypes the names of her active Claude Code sessions into a notes file. She wants output that a script can read instead.

Claude Code provides that with one command:

```bash
claude agents --json
```

Plain `claude agents` opens agent view, the research-preview screen for background sessions. With `--json`, the command prints the sessions as a JSON array and exits. The array covers two groups: sessions with a running process, and background sessions in the `working` or `blocked` state that have no running process.

One caveat matters to Priya, because she also works in dev containers. If `~/.claude` is shared between several machines or containers, a running session can be missing from the list.